`OTEL_RESOURCE_ATTRIBUTES` supplies values that Claude Code, starting with version 2.1.161, includes as labels on its metric datapoints. Because the values travel with each datapoint as labels, usage metrics can be sliced by custom dimensions. The changelog for Claude Code gives team and repo as examples of dimensions that can be used in this way.